The team behind a meal-planning app is renaming a field that appears in both the web client and the server. The two live in separate GitHub repositories, and an agent that sees only one side can fix only half of the change.

A Claude Managed Agents session (beta) can mount both repositories at once. In the Python SDK, build a list with one `github_repository` entry for each, giving each its own directory:

```python
resources = [
    {
        "type": "github_repository",
        "url": "https://github.com/org/frontend",
        "mount_path": "/workspace/frontend",
        "authorization_token": "ghp_your_github_token",
    },
    {
        "type": "github_repository",
        "url": "https://github.com/org/backend",
        "mount_path": "/workspace/backend",
        "authorization_token": "ghp_your_github_token",
    },
]
```

Pass that list as the `resources` argument of `client.beta.sessions.create()`, together with `agent` and `environment_id`. The sandbox then holds the client code in `/workspace/frontend` and the server code in `/workspace/backend`. Each `url` must be the HTTPS form without a `.git` suffix.